**Q: Total silence in `mcp-proxy`: no reload message, no error. This is after renewing our own server certificate on a Claude Enterprise MCP tunnel. Where do I look?**

`TLS certificate reloaded` should appear within 2 minutes of writing the files. If that line is missing and the log shows no failure either, there are two cases:

* **You used `mv` or `install` on Docker Compose.** The proxy doesn't see files replaced that way. Create both containers again, and they start with the new files.
* **Anything else.** The proxy didn't see the files, so check that you wrote them to this install.

On Docker Compose, using `cp` for the replacement avoids the first case.